**Can one issuer list both a key URL and pasted keys?**

No. When you register an issuer for Claude Platform's Workload Identity Federation, you pick a single source for its public signing keys (the JWKS) and fill in only the field that goes with it. An alternate location for OIDC discovery goes in the optional `discovery_base` of `discovery` mode. A direct JWKS address goes in `url` under `explicit_url`. Keys supplied by hand go in `keys` under `inline`. If the issuer's TLS comes from a private CA, the two fetching modes also take an optional string named `ca_cert_pem`.